**Data retention exemption: reach and limits**

The data retention exemption is obtained by application, and the applicant is an organization that already has Legacy ZDR (legacy zero data retention). It permits supported Covered Models, the Claude models that normally require 30-day retention, to be used under Legacy ZDR for internal use. Three platforms fall within the application: the Claude API, Claude Platform on AWS, and Claude Models on Google Cloud (Anthropic managed).